Exporting `ANTHROPIC_API_KEY` does not prepare a script for every Claude Admin API task, because one group of endpoints turns API keys away and accepts only an `org:admin` OAuth bearer token. The SDK and the `ant` CLI read that token from `ANTHROPIC_AUTH_TOKEN`, but they use the API key when both variables are set. Creating, listing and archiving service accounts falls in this group, whether through `/v1/organizations/service_accounts`, Python's `client.beta.organization.service_accounts` or `ant beta:organization:service-accounts`.